**Is there one official "Claude tokenizer" behind the counting endpoint?**

*I'm writing an internal wiki entry and want to say which tokenizer our numbers come from.*

There isn't a single one to name. Claude's token counting endpoint (`/v1/messages/count_tokens`) measures your input with the tokenizer of the `model` given in that particular request. Send identical messages with `claude-opus-4-6` and then with `claude-fable-5-2`, and the two `input_tokens` values can differ, because Claude Opus 4.6 predates the tokenizer introduced with Claude Opus 4.7, while Claude Fable 5.2 uses it. For your wiki, record the model ID next to every count, since a number means little without it. Also note that each result is an estimate: the input tokens used when the message is actually created might differ by a small amount.